**Timeline: Claude releases of May and June 2024**

Reference answers in the Claude Cookbook guide to retrieval augmented generation (RAG), published July 2, 2024, recorded these Anthropic releases.

| When | What happened |
|---|---|
| May 2024 | Claude.ai and the Claude iOS app launched in Europe |
| May 30, 2024 | Tool use became generally available |
| June 2024 | Claude.ai and the Claude iOS app launched in Canada |
| June 20, 2024 | Claude 3.5 Sonnet became generally available |

**The apps.** Europe came first and Canada followed. Both launches covered the same pair of products, Claude.ai and the Claude iOS app, and the references dated them by month only.

**The model and the feature.** Tool use and Claude 3.5 Sonnet were separate releases with separate dates. Tool use reached general availability three weeks earlier, so June 20, 2024 belongs to Claude 3.5 Sonnet alone and May 30, 2024 belongs to tool use.

**What tool use involved.** As described in July 2024, tool use was a hand-off between the Claude API and the developer's code. When Claude decided to use a tool, the API response carried a `stop_reason` of `"tool_use"`. The developer then pulled the tool's name and its input out of the response and ran the tool code client-side. The exchange continued when the developer sent the outcome back to Claude inside a `tool_result` content block.